**Can I delete the Claude Tag channel's resource block now and grab transcripts after the apply?**

Deletion protection is already off from my first apply. I figured I'd tidy up later.

Reverse that order, because the removal is permanent and deletes the channel's settings, sessions, memory, and other Claude Tag data. The last stage runs like this:

1. Check the channel in claude.ai, since removal also deletes configuration that Terraform doesn't show.
2. Export the transcripts that you must keep.
3. Delete the `anthropic_beta_claude_tag_slack_channel` resource block.
4. Run `terraform apply` again.

Step 4 removes the Slack channel from Claude Tag. The resource belongs to Anthropic's Terraform provider and calls the Claude Tag API, which is in beta for Claude Enterprise organizations only.